`/claude-api build-eval`, a workflow of the claude-api skill, finishes with four things in the user's hands: an input set they have reviewed, a grading method they have validated, a runnable script and a baseline number. The baseline is the score from running the whole input set on the model the user cares about. An earlier pilot run can supply that number under one condition: it already covered the whole set. If it covered less, the full set is run before handover.